**A few unguarded seconds at startup**

A cluster administrator notices that new Claude Code self-hosted runner pods can briefly reach the internet before the restrictions take hold. He considers adding a fixed sleep.

Some network plugins apply a policy shortly after a pod starts. For runners behind the self-hosted Agent Proxy (public beta), the fix is an init container in the pod template that tests the egress rule instead of guessing:

```yaml
spec:
  initContainers:
    - name: wait-for-egress-rule
      image: <your-registry>/claude-runner:latest
      command:
        - timeout
        - "60"
        - bash
        - -c
        - |
          connects() { timeout 2 bash -c 'exec 3<>"/dev/tcp/$0/$1"' "$1" "$2" 2>/dev/null; }
          passes=0
          until [ "$passes" -ge 3 ]; do
            if ! connects "${KUBERNETES_SERVICE_HOST:?}" "${KUBERNETES_SERVICE_PORT:?}" &&
              ! connects 1.1.1.1 443 && ! connects 169.254.169.254 80 &&
              connects <proxy-host> 8443
            then passes=$((passes + 1)); else passes=0; fi
            sleep 1
          done
      securityContext:
        allowPrivilegeEscalation: false
        capabilities:
          drop: ["ALL"]
```

It finishes once the outside addresses are blocked and the proxy answers on three consecutive passes. Should that take longer than 60 seconds, the init container fails and the runner doesn't start.